# How to Set Up and Deploy the Cloudflare Worker Sandbox Demo

These steps deploy the container-free Cloudflare Worker variant of the self-hosted sandbox demos in anthropics/claude-quickstarts.

**1. Check the prerequisites.** You need Node 20+, a Cloudflare account, the `ant` CLI 2.0 or later and `jq`. Run `ant auth login` once, or export `ANTHROPIC_API_KEY` in your shell.

**2. Create the environment and the agent.** Work from `managed-agents/self-hosted-sandboxes/webhook-demo/`:

```sh
ant apply .
jq -r '.resources["./environments/webhook-demo.yaml"].id' claude-lock.json
```

The first command reads the agent from `agents/webhook-demo.md` and the environment from `environments/webhook-demo.yaml`. It shows a plan, creates both resources after you approve, and writes their IDs to `claude-lock.json`. The second command prints the `env_...` ID. Five webhook-started providers share this directory, so skip `ant apply .` if you already ran it for another of them.

**3. Mint the environment key** in the Console, under Environments, then the environment, then Keys.

**4. Deploy the Worker.** Put the `env_...` ID into `wrangler.toml` as `ANTHROPIC_ENVIRONMENT_ID` before the deploy command:

```sh
cd cloudflare-worker
npm install
npx wrangler secret put ANTHROPIC_ENVIRONMENT_KEY
npx wrangler secret put ANTHROPIC_WEBHOOK_SECRET
npx wrangler deploy
```

Any placeholder will do for the webhook secret at this stage. The deploy prints a URL of the form `https://self-hosted-sandbox-worker.<you>.workers.dev`.

**5. Register the webhook.** In the Console, open Manage, then Webhooks, and register that URL for the event `session.status_run_started`. Do this in the same workspace as the environment.

**6. Replace the placeholder.** The Console issues a `whsec_...` secret. Copy it and set it for real:

```sh
npx wrangler secret put ANTHROPIC_WEBHOOK_SECRET
```